Two supervisors compare needs over lunch. One runs a transactional clinic whose clients bring in nondisclosure agreements and vendor contracts. The other runs an immigration clinic where students must order events from stacks of client papers.

The `/legal-clinic:build-guide` skill, in the legal-clinic plugin of the anthropics/claude-for-legal repository, gives an example for each in its cross-plugin checks step, which wraps skills from other plugins in supervision.

For a transactional clinic, it suggests `commercial-legal:review` (NDA triage, vendor review). The student runs the review, and the output is flagged for supervisor review before going to the client.

For an immigration clinic, it suggests `litigation-legal:chronology` to build a timeline from client documents. That timeline is flagged for supervisor review before it feeds a filing.

If either supervisor wants the skill, Claude is told to record its name, when students should use it, and the supervision wrapper.